**`HelperMethods` in the Ruby MCP weather server**

`HelperMethods` is the module holding `make_nws_request`, `format_alert` and `error_response` in the Ruby Model Context Protocol (MCP) weather tutorial. A tool class gains them with `extend HelperMethods`. `make_nws_request` queries the National Weather Service API (base URL `https://api.weather.gov`) and returns nil on a non-success response or an exception.

```ruby
USER_AGENT = "weather-app/1.0"

module HelperMethods
  def make_nws_request(url)
    uri = URI(url)
    request = Net::HTTP::Get.new(uri)
    request["User-Agent"] = USER_AGENT
    request["Accept"] = "application/geo+json"

    response = Net::HTTP.start(uri.hostname, uri.port, use_ssl: true, read_timeout: 30) do |http|
      http.request(request)
    end
    return unless response.is_a?(Net::HTTPSuccess)

    JSON.parse(response.body)
  rescue StandardError
    nil
  end
end
```